**Is it true there's a folder in anthropic-sdk-java that the code generator leaves alone, where I can add my own sample code?**

Yes, it is `anthropic-java-example/`. Most of the Anthropic SDK for Java is generated code, but CONTRIBUTING.md states that the generator will never modify the contents of that directory. All the files in it can be freely edited, and you can add new ones. To run an example, use the Gradle task of that module:

```sh
# Run an example
$ ./gradlew :anthropic-java-example:run
```

Elsewhere in the repository, manual edits may run into merge conflicts with changes from the generator, whereas this directory is outside its reach.